**Q: I'm building a report of changes made through Claude Desktop's local Microsoft 365 connector. Can I just filter `builtin_m365_call` events on `is_write` being `true`?**

That filter alone can overcount. In the `builtin_m365_call` audit event from Claude Desktop on 3P, `is_write` is `false` only when the app confirms that the tool does nothing but read. Every other case is marked `true`, so `true` is not proof that a write happened.

Use the tool name instead. Take the `m365_tool` attribute, which holds names such as `outlook_email_search`, and compare it with the connector's read and search tools. Count any tool that isn't one of those as a write.